An actuary named Helen found her Claude usage paused, even though her team's shared monthly allowance still had plenty left. Her Claude Enterprise admin couldn't see why at first.

Her team uses a pooled group budget, one monthly amount that all group members draw from. Every request counts against two things: the member's own monthly limit and the group's pool. A member stops when their own limit runs out, or when every pooled budget they can use is used up. Helen had hit her personal limit, which the admin had calculated as an equal share of the pool.

The fix is to treat the per-member limit as a guardrail, not an equal share, so the admin should raise it enough for heavier users to draw more of the pool. Usage can go slightly over a limit before it pauses, so totals may land a little above the figure.